**Q: Which scope types can appear in `anthropic_effective_spend_limits`?**

There are seven. In this data source of the Anthropic Terraform provider, which reports members' effective spend limits as rows in `items`, the `items.scope` attribute has these variants: `organization`, `organization_service`, `rbac_group`, `seat_tier`, `usage_tier`, `user` and `workspace`. Each one is a nested attribute under `scope`, and all of them are read-only. You read them from the returned rows, since the only arguments that the data source accepts are `max_items`, `period` and `user_ids`.